The hardest tier of tests for a catering-quote assistant on the Claude API was written like riddles: "the gathering whose headcount is that of the former event less its absentees." The model often fails these cases, and the developer takes that as proof that the tier is demanding.

An eval audit, which checks that a test suite is sound before its scores are trusted, treats such cases as defects. When a case looks hard only because it is worded obscurely, its score measures how well the model deciphers the prompt. It says little about quoting skill. The fix is to state the problem plainly and let the problem itself be hard. The developer writes "85 guests, 12 vegetarian, two courses" in clear words, then adds real difficulty such as tiered pricing, a minimum order and a late change to the headcount.